A catalog page in an HR chatbot's back office lists the instruction bundles the company uploaded itself. Its filter compares `source` to the string `"custom"`, and after a beta header was dropped it matches nothing. A column fed by `directory` is also empty.

The bundles are Agent Skills, folders of instructions, scripts and resources, served by the Skills API on the Claude API. With the `skills-2025-10-02` header, `source` was a string, either `"custom"` or `"anthropic"`. Without the header it is an object such as `{"type": "custom"}`, and the example catalog value is `"anthropic_example"`. The filter should read `source.type`.

The version object also changed. The beta included `directory`, and the current shape has no such field. Since `directory` always equaled the Skill's `name`, the column can display the name instead.